An application that carries its own polyfills would clash with a library exposing public copies of the same attribute or compiler types. To avoid that collision, the official C# SDK for the Claude API keeps its polyfilled types out of the public surface. Where a netstandard2.0 package already provides a type, as `System.Threading.Tasks.Extensions` and `System.Collections.Immutable` do, the SDK takes a reference rather than writing a polyfill. The accessibility that the CLAUDE.md of anthropics/anthropic-sdk-csharp prescribes for polyfills is `internal`.